Inbound access to the Kubernetes pod of Claude Code's self-hosted Agent Proxy is limited separately for each of its two listeners. The main listener accepts only your runners, or the TLS terminator in front of the proxy. The health listener accepts only your monitoring, probes and load balancer health checks. Enforce both limits with a NetworkPolicy that your network plugin enforces over IPv4 and IPv6. If runners are outside the cluster, also restrict the internal load balancer's source rules to the runners' network.